Veterinary clinics are the customers of a small startup whose appointment software runs on TypeScript. The lead developer wants Claude to carry out multi-step jobs as an agent, and she has spent ten minutes searching npm for a dedicated agents package.

The package she needs is the Anthropic SDK itself, which is how TypeScript code reaches Claude Managed Agents.

```bash
npm install @anthropic-ai/sdk
```

```typescript
import Anthropic from "@anthropic-ai/sdk";

const client = new Anthropic();
```

Once the client exists, the Managed Agents methods are found under its beta namespace, `client.beta`. She calls `client.beta.environments.create` to set up an environment, `client.beta.agents.create` to define the agent, and `client.beta.sessions.create` to start a session that uses both. If she needs a class, method or field beyond these, she should check the TypeScript SDK repository or the docs, and not guess it from cURL shapes or from another language's SDK.